**Closing a runner's direct path to the Anthropic API**

Once a Claude Code runner on a Linux VM should call the Anthropic API only through the self-hosted Agent Proxy, which is in public beta, direct access is closed in two places. In the rule file `/etc/claude-runner-egress.nft`, delete `elements = { <api-range> }` from the set if you put it there. In the loaded nftables ruleset, clear the allowed addresses from the set named `direct_api` by running `sudo nft flush set inet claude_runner direct_api` on the VM.